The Anthropic account team handles access requests for self-hosted Claude Managed Agents, the form of Claude Managed Agents in which you run the server yourself. To request access, contact your account team. The case differs if you already belong to a Claude Console organization that has access: sign in to the Claude Console at https://platform.claude.com and switch to that organization.